**Migrating to the tool runner: do I have to rewrite my lookup functions?**

My hand-written loop calls `getForecast(input.city)` from a switch statement. If I move to the tool runner in the Claude TypeScript SDK, where does that logic go?

Keep the function as it is. With the tool runner (in beta), each tool defined through `betaZodTool()` has a `run` function, which holds the code that executes when Claude calls that tool. It can simply wrap the same lookup that your manual loop was calling:

```typescript
const getForecast = (city) => `${city}, next three days: 38F, 45F, and 52F, sunny`;

const forecastTool = betaZodTool({
  name: "get_forecast",
  description: "Get the weather forecast for the next few days for a city.",
  inputSchema: z.object({
    city: z.string().describe("The city to check"),
  }),
  run: async ({ city }) => getForecast(city),
});
```

Here `betaZodTool` comes from `@anthropic-ai/sdk/helpers/beta/zod`, and `z` comes from Zod 3.25.0 or later.